**One task in 57 below where it started**

A score of 74.3% over three fresh runs left the final configuration 1 task in 57 short of the Claude Opus 5 starting point. Whether that counts as holding quality depends on the yardstick: it was within the preset 2-point tolerance by only 0.14 of a task, and under the 43-of-57 threshold applied to the search's own verdicts. This marginal accuracy accompanies the 61% saving from Claude Sonnet 5 at `low` effort plus one prompt edit, found on tau2-bench retail by Anthropic's first run of the Claude API skill's `hillclimb`.